Equal accuracy for roughly 70% to 87% of the spend was available to Claude Fable 5 on four benchmarks that Anthropic ran: WideSearch, DeepWideSearch, BrowseComp and GDPval. The extra money spent at the model's default effort level produced no measurable gain on any of them. The cheaper setting was `medium`, one of the effort levels that Claude Platform lets a developer choose for each request. Anthropic presents such comparisons as a guide, to be verified on one's own workload.